`/autocompact` and `/advisor` both work from mobile and web over Claude Code Remote Control when given an argument. From v2.1.221, `/autocompact` takes the window size. From v2.1.260, `/advisor` takes the model, or `off` to turn the advisor off.

```text
/autocompact 500k
/advisor opus
/advisor off
```